**How should the workshop's postmortem start, and what do follow-up tasks need?**

Under the postmortem-report skill from Anthropic's "Ship Your First Managed Agent" workshop, the first required item is a headline followed by a summary three or four sentences long. The last required item is the list of action items, and every one of them must name an owner team and carry a priority. An action item that lacks either of those does not meet the skill's requirements. Between those two parts sit the table of pages, at least one chart from real data, and the analysis of each root cause.